**I assumed I'd just write `Model: "claude-opus-5-6"` when creating a Managed Agents agent in Go. Is that right?**

No. On `anthropic.BetaAgentNewParams`, the struct passed to `client.Beta.Agents.New` in Anthropic's Go SDK, the model is given as a config struct. The model name goes in that struct's `ID` field:

```go
agent, err := client.Beta.Agents.New(ctx, anthropic.BetaAgentNewParams{
    Name: "Coding Assistant",
    Model: anthropic.BetaManagedAgentsModelConfigParams{
        ID: "claude-opus-5-6",
    },
})
if err != nil {
    panic(err)
}
```

The type to remember is `anthropic.BetaManagedAgentsModelConfigParams`. It is assigned by value, with no `&`, and `ID` takes the string `"claude-opus-5-6"` directly, without an `anthropic.String` wrapper. In Claude Managed Agents the model is a setting of the agent object, alongside the system prompt and tools.